Suppose you rebuild the sandbox image for self-hosted Claude Managed Agents on Kubernetes, push it under a tag you used before, and find that nodes still run the earlier image. That is what happens when `image.pullPolicy` is `IfNotPresent` in `cma-values.yaml`, and it is why tags must never be reused under that policy. The reason to choose it anyway is availability: by default, a registry that is down keeps sandboxes from starting, while `IfNotPresent` uses the images the nodes already hold.